**Comparison: two moments to confirm a tool call in Claude Managed Agents**

A client of Claude Managed Agents (beta, header `managed-agents-2026-04-01`) approves or rejects a tool call with a `user.tool_confirmation` event. The event names the call through `tool_use_id`, which is the tool call's event ID (`toolUseId` in Java, `toolUseID` in PHP, `ToolUseID` in C# and Go), and sets `result` (`Result` in C# and Go) to `"allow"` or `"deny"`. The payload is the same in both approaches below, and only the trigger differs.

| | Confirm on idle | Confirm on arrival |
| --- | --- | --- |
| Trigger | `session.status_idle` with `stop_reason.type` of `requires_action` | `agent.tool_use`, `agent.mcp_tool_use`, or `agent.custom_tool_use` with `evaluated_permission` of `ask` |
| Where the ID comes from | Each entry in `stop_reason.event_ids` | The tool call event itself |
| Session status at that moment | Idle | Can still be `running` |

The idle approach is the basis of the short approve-everything loop: stream with `client.beta.sessions.events.stream(session.id)` in Python, send `"result": "allow"` for every listed ID, and break on `end_turn`. That loop is appropriate only when the session has no custom tools and does not run in a self-hosted sandbox.

The arrival approach is the one to use when the agent has workflow runs open or the session has async tools. Under either condition a call can wait for your confirmation while the session continues as `running`, so answer it as soon as its event appears:

```python
if event.type == "agent.tool_use" and event.evaluated_permission == "ask":
    client.beta.sessions.events.send(
        session.id,
        events=[
            {"type": "user.tool_confirmation", "tool_use_id": event.id, "result": "allow"},
        ],
    )
```

Workflow runs make the idle event unreliable in a second way. A `user.interrupt` does not end any open run, and a running one can keep the session `running`, so the `session.status_idle` that usually follows an interrupt might not arrive.